**The two-part check before running streamed strict tool calls**

The `message_stop` event and the `tool_use` stop reason together form the test a Claude API client applies before executing anything from a streamed response whose tools have `strict: true`, the setting that makes Claude's tool inputs follow a JSON Schema. Both must be present. A stream that closes with an `error` event fails the test, as does one that reports any other stop reason, because the final tool call in it might be incomplete.